Anthropic's `k12-lesson-differentiation` skill tells Claude never to label anything "CER" or "sensemaking" on a printed science worksheet, because both are teacher terms. CER abbreviates Claim / Evidence / Reasoning, and organizer labels on the student page spell those three words out as "Claim / Evidence / Reasoning". The sensemaking frame is introduced to students with the words "Check your thinking".